A colleague at an ad agency just asked Claude to pull a campaign report through a connector, and the developer wants evidence from her own cluster that the request arrived. The reporting MCP server sits behind a Claude Enterprise MCP tunnel on Kubernetes.

The tunnel stack's proxy, the `mcp-proxy` container, logs `request completed` lines that carry this evidence. She runs this command no later than 2 minutes after the call, matching the `--since=2m` window:

```bash
kubectl -n mcp-tunnel logs -l app.kubernetes.io/component=gateway \
  -c mcp-proxy --prefix --tail=-1 --since=2m | grep "request completed"
```

Two fields matter in the output. She picks the line whose `request_host` holds the connector's hostname, and then she reads `status`, which is the response from her MCP server. A `200` or `202` at the time of the request tells her that the tunnel works.